**How to run a script before every Bash call in Claude Code**

A hook is something of your own that Claude Code runs at a set point in its lifecycle, for instance just before a tool call or as a session starts. Hooks live under the `hooks` key. That key is unset by default, so no hooks run until you add some.

1. **Pick a settings file.** Any of the four works: user (`~/.claude/settings.json`), project (`.claude/settings.json`), local (`.claude/settings.local.json`), or the managed settings your organization deploys. Hooks from all four merge, so adding one in your user file doesn't replace those in the project file.

2. **Name the event.** The `hooks` value is an object whose keys are hook events. To act before a tool call, use `PreToolUse`.

3. **Add a group.** Each event holds an array of groups, and a group has two fields, `matcher` and `hooks`. Setting `matcher` to `"Bash"` selects Bash tool calls.

4. **Describe the handler.** Every entry in the group's inner `hooks` array has a `type`. A script uses `"command"`. The remaining types are `"prompt"`, `"agent"`, `"http"`, and `"mcp_tool"`, for prompts, agents, HTTP requests, and MCP tools.

The finished `settings.json`:

```json
{
  "hooks": {
    "PreToolUse": [
      {
        "matcher": "Bash",
        "hooks": [
          { "type": "command", "command": "~/.claude/hooks/check-bash.sh" }
        ]
      }
    ]
  }
}
```

The word `hooks` appears twice. The outer one is the setting, keyed by event, and the inner one is the list of handlers for a single matcher.